The plan for an auction-house cataloguing agent was simple: once the conversation with Claude grows past a token threshold, drop the old provenance lookups. The Java developer chained `.inputTokensTrigger(N)` onto the edit's builder, and the build broke.

That shortcut method does not exist on a context editing edit builder in the Anthropic Java SDK. Context editing is a beta Claude API feature in which an edit strategy, such as `BetaClearToolUses20250919Edit`, is paired with a trigger. The trigger is an object of its own. The developer builds a `BetaInputTokensTrigger` separately and then passes it to the edit's builder. The whole configuration reaches the request through `.contextManagement(BetaContextManagementConfig.builder()...)` and is sent with `client.beta().messages()`.

For the exact setter names, `javap` on the edit class and on the trigger class lists them, which is safer than guessing a second time.